The earnings-analysis skill in Anthropic's earnings-reviewer plugin requires four trend charts that each cover the last 8-12 quarters. Quarterly revenue progression is a bar chart that shows beat/miss versus estimates each quarter and highlights the current quarter. Quarterly EPS progression is also a bar chart, showing adjusted and GAAP figures with beat/miss versus estimates. Quarterly margin trend is a line chart of gross, EBIT and net margin. Key operating metrics is a multi-line chart of whatever is relevant, such as customer count, ARPU or units sold.